**Components and Quality on the plugin Usage tab**

**Components** and **Quality** are two groups of figures on the **Usage** tab of a published plugin in the Claude directory developer portal. **Components** shows how often each skill, command, agent, hook, and MCP server is used. **Quality** reports load errors by Claude Code version, and for each MCP server it gives tool calls, error rate, and latency.